**Tool spans that the API skips in Managed Agents**

Tool spans such as `anthropic.tool_use <tool>` record tool runs in OpenTelemetry, but the Claude API leaves them out in several Managed Agents cases. It emits none for a tool running in a self-hosted sandbox, where the worker in the SDK runs the tool and emits its span. It emits none for a multiagent tool or the advisor tool. It also emits none when a use is denied, whether by the server under the `auto` permission policy or by the application in a `user.tool_confirmation` event.